A museum's exhibit-label generator has three kinds of folders: drafts the agent may change, a style guide it may only consult, and everything else. The developer began wrapping each file operation in hand-written path checks.

Self-hosted Claude Managed Agents sandboxes already offer this through the SDK's `AgentToolContext`. It confines `read`, `write`, `edit`, `glob` and `grep` to the working directory plus any directories in `allowed_roots` (`allowedRoots` in TypeScript, `AllowedRoots` in Go). In addition, `write` and `edit` refuse paths under `read_only_roots` (`readOnlyRoots`, `ReadOnlyRoots`). Drafts become the working directory. The style guide, kept outside it, is added to `allowed_roots` to be reachable and to `read_only_roots` to be protected from those two tools.

The guardrail covers only the file tools. It does not constrain `bash`, so a shell command is not stopped by these lists from touching the style guide or other paths.